**Q: `.claude/settings.json` is missing when the Claude Code Migration Kit's translation step starts. What is Claude told to do?**

A: Stop and wait. The kit's prompt `prompts/04-translation-kickoff.md` tells Claude to verify `.claude/settings.json`, the file that makes the banned commands deny, before any fan-out to agents. When the file is missing, Claude either asks the human to install `templates/settings.json` or records the human's explicit waiver in the deviation log.

Claude is told never to install the file and never to overwrite it. The prompt, written in the human's voice, gives the reason: "installation is my act, because that's the moment I decide the referee price."